**What to return for skipped computer actions**

`Not executed: an earlier computer action in this turn failed.` is the reply for any computer action your application skips because a previous one in the same turn failed. Suppose a Claude API response holds three `tool_use` blocks and the second fails: the third is not run and receives that text. Actions execute one after another in order, and a loop that reads only the first block has to be updated to walk through all of them. These rules apply to batch actions from the computer use toolset, `computer_toolset_20260801`.